**`strictKnownMarketplaces` treats each source form as distinct**

`strictKnownMarketplaces` is the managed allowlist that Claude Code checks plugin marketplace sources against, and it does not treat equivalent forms of one repository as the same source. A `github` entry for `your-org/your-marketplace` does not admit a `git` URL that clones that repository. A trailing slash, a `.git` suffix, or `ssh://` instead of `https://` each makes a different value. When developers add a marketplace from more than one source, the administrator has to include an entry for every one of them.